**Stopping compaction when its hook does not respond**

By default, compaction goes ahead in a Claude Agent SDK session even when the hook callback for it times out, because Claude Code only records the failure in its log and moves on. The same log-and-continue treatment covers late callbacks on `Notification` and `PostModelSwitch`. An application that wants compaction blocked after a timed-out `PreCompact` callback gets that result with the setting `onFailure: "block"`.